"Should we just pick the strongest reasoner and be done?" asks the lead of a team building an agent that reconciles construction bids against blueprints and supplier quotes over many steps.

Anthropic's recommendation is to begin with Claude Opus 5.6, which suits most workloads and is built for long-running agentic coding and knowledge work. The team should run its evals, its own set of test cases, on that model. If scores disappoint, the next step is raising the effort parameter and testing again. Claude Fable 5.2 comes in when Claude Opus 5.6 at higher effort still falls short, or when the job is clearly demanding reasoning or long-horizon agentic work.

One check precedes either choice: any organization that uses zero data retention should review the data retention requirements before selecting Claude Opus 5.6 or Claude Fable 5.2.